**I figured a mismatched thinking block always means the call blows up, so no errors means we're fine. Right?**

No. On models with preserved thinking, such as Claude Fable 5.2 or Sonnet 5.5, the Claude API requires the conversation before a replayed `thinking` block to match what the block's `signature` recorded. Failing that check has two possible results. With `error`, the request fails, which is the case you are picturing. With `drop_block`, the reasoning after the edit point is lost instead of the request failing. An error log can therefore stay clean while conversations are losing their earlier reasoning. To know whether your harness is healthy, look for dropped blocks as well as failed requests.